"No spread available" on an internal cost sheet means an operation's hours rest on a routing standard and no recorded actuals exist for that operation to set a low or high. When those actuals do exist, they bound the routing figure, which stays the expected value. If the basis is closed-job actuals instead, the expected figure is the median work order, and the extremes among the recorded work orders become the bounds. These are the range rules for rung 1 (routing) and rung 2 (closed-job actuals) in the quote-build skill of the Claude for Manufacturing plugin.